**How to configure Claude Code that you distribute yourself**

This procedure suits a team that ships Claude Code through its own channel, chooses the installation location by hand, and authenticates with API keys or `apiKeyHelper`. The variables go under the `env` key of a `settings.json` file, which applies them each time `claude` runs.

```json
{
  "env": {
    "DISABLE_UPDATES": "1",
    "DISABLE_INSTALLATION_CHECKS": "1",
    "DISABLE_LOGIN_COMMAND": "1",
    "DISABLE_LOGOUT_COMMAND": "1",
    "DISABLE_DOCTOR_COMMAND": "1"
  }
}
```

1. **Stop self-updates.** `DISABLE_UPDATES` blocks every update, including a manual `claude update` or `claude install`. The looser `DISABLE_AUTOUPDATER` stops only automatic background updates and lets `claude update` through, so it is not enough when users should not update on their own.
2. **Silence installation warnings, with care.** Include `DISABLE_INSTALLATION_CHECKS` only if you manually manage where Claude Code is installed. On a standard installation it can conceal real problems, so drop the line in that case.
3. **Remove sign-in commands.** `DISABLE_LOGIN_COMMAND` hides `/login`, which helps when authentication happens externally through API keys or `apiKeyHelper`. Hiding `/logout` takes a separate variable, `DISABLE_LOGOUT_COMMAND`.
4. **Hide in-session diagnostics.** `DISABLE_DOCTOR_COMMAND` hides the `/doctor` setup checkup skill together with its alias `/checkup`. This fits managed deployments in which users shouldn't run setup diagnostics from a session. It does not affect the terminal: `claude doctor` continues to run there.

Each of these variables takes effect with the value `1`.